**I want Claude Code to stop updating itself completely. Is there an "off" value for the update channel setting?**

There isn't. `autoUpdatesChannel` takes only `"latest"` or `"stable"`, and it chooses which release channel background auto-updates and `claude update` follow. Either value leaves auto-updates running. To switch Claude Code's auto-updates off entirely, set the `DISABLE_AUTOUPDATER` variable inside the `env` key of your settings. If what you really want is fewer risky releases, `"stable"` gives you a version that is typically about one week old and skips releases with major regressions.